To get a drafted reply to a feature request that will not be built, a user of Anthropic's customer-support plugin can type this command, which appears among the usage examples of the skill that handles it:

```
/draft-response Responding to a feature request we won't be building
```

The general form is `/draft-response <context about the customer question, issue, or request>`, and the argument hint reads `<situation description>`. The command runs the plugin's draft-response skill, which writes customer-facing responses.